**Q: Our estimator has twenty years on the floor and is very sure of his setup times. Can Claude for Manufacturing log his numbers as measured?**

Not if they are ballparks. In the machining data of the Claude for Manufacturing profile, an estimator's ballpark is recorded as `assumed`, and it is never recorded as measured because it was typed with confidence.

Every setup and tool-change figure carries a basis of `measured` or `assumed`. An assumed figure is named whenever it accounts for a variance. The plugin's `config-profile.md` gives the reason: this "is what makes a 36% gap traceable to a guessed tool-change time rather than a mystery."